Jonas, a freelance consultant, keeps losing track of the Zoom chat channels he belongs to across his projects. He wants a small personal tool that searches them and shows who is in each one and who administers it.

The permission for this is the classic OAuth scope `chat_channel:read`, described as "View current user's team chat channels". The Zoom plugin in Anthropic's knowledge-work-plugins repository lists seven associated APIs for it: Get a channel, List channel members, List channel administrators, List the members of a mention group, List channel mention groups, List user's channels, and Search user's or account's channels.

Jonas can build his overview from List user's channels and his search box from Search user's or account's channels. For each result, List channel members and List channel administrators supply the names. He requests `chat_channel:read` when he sets up the app.